Each stage in the life of a high-volume Claude Platform agent points to a next step for handling tool context. On day one, repeated tool definitions call for prompt caching. Reaching 10 tools, or noticing the baseline context usage, is the cue for tool search. Individual conversations long enough to make early results irrelevant signal that context editing should be added. Finally, repetitive chains of small tool calls that could run as one batch are a reason to consider programmatic tool calling.